**`CLAUDE_CODE_PROVIDER_MANAGED_BY_HOST` and auto mode review**

`CLAUDE_CODE_PROVIDER_MANAGED_BY_HOST`, set by a host platform that embeds Claude Code, limits the reach of `CLAUDE_CODE_DISABLE_EXPERIMENTAL_BETAS`, the variable that turns off pre-release capabilities. With the host variable set, auto mode sessions on Amazon Bedrock, Google Cloud's Agent Platform, Microsoft Foundry or a Claude apps gateway (Anthropic's self-hosted gateway) continue to ask the server for classifier review. Requests in those sessions carry an extra `anthropic-beta` value and a `safeguards` request field for that review.